# One question to ask between backup and launch

A developer inherits the agents behind a comic-book inventory app, along with a changelog line from her predecessor: "rotated encryption key, old laptop was stolen." She is now upgrading self-hosted Claude Managed Agents and assumes the matter was closed back then.

That history adds a step. Anyone who ever rotated the encryption key because it might have leaked should replace the signing key, which is a separate key, during the upgrade. The rule covers Kubernetes and Docker Compose deployments alike.

Timing is specific:

1. Back up the database, and redo the backup if any error appears.
2. Replace the signing key.
3. Start the new release, which migrates the database and then starts the server.

The condition is a rotation prompted by a possible leak, however long ago it happened, so the stolen-laptop entry qualifies.